**Troubleshooting: Claude doesn't seem to remember earlier chats**

**Symptom.** You told Claude something in one chat, and a new chat shows no sign of it.

**Check whether memory is on.** Memory, the feature through which Claude carries notes between chats, is on by default on personal plans. It can still be off for you, and one possible reason is that your institution has turned it off. To check, ask Claude in a chat to list everything it knows about you that you didn't say in that conversation, and add the request "If your memory is turned off, tell me that."

**Check where the known items come from.** In the same message, ask Claude to label each item with its origin: memory, your standing instructions, or somewhere else. The labels show which items Claude attributes to memory.

**Check what memory holds.** If memory is on, open Settings and go to the memory section. You can read the contents there, and you can edit them. When you can't find that part of Settings, ask Claude where it is. Claude decides what is worth keeping, so a detail that you mentioned may not have been noted.

**Consider your plan.** On paid plans, Claude can search your past chats in addition to using its memory notes. If you are on a paid plan, that gives Claude another route to something you said earlier.